**Splitting up an overgrown instructions file**

The project instructions in Mei's repository have grown to cover database conventions, frontend style, and test naming, all in one CLAUDE.md. Claude Code gets the database guidance even when she is adjusting a button.

Rules solve this. Claude Code rules are modular instruction files in `.claude/rules/` that load alongside CLAUDE.md. Mei can move each topic into a file of its own:

```
.claude/rules/database.md
.claude/rules/frontend.md
```

To keep the database guidance out of frontend work, she path-scopes that rule. She adds a `paths:` field to its YAML frontmatter, the settings block between an opening `---` on the file's first line and a closing `---`. A path-scoped rule loads only on demand for matching files, which keeps context lean.